Dozens of CloudFormation stacks fill the AWS account of an esports tournament platform. An engineer has to cut Anthropic off from a retired Amazon S3 bucket, can't tell which stack belongs to it, and fears losing the data.

The bucket is customer-owned storage for Enterprise Frontier Safeguards (EFS, a beta feature of Claude Platform). With a CloudFormation setup, deleting the bucket's stack removes Anthropic's access and keeps the bucket and its key. The original deploy command holds the stack's name, in one of two forms:

- `anthropic-storage-<RoleDigest>`
- `anthropic-storage-<organization ID>`, for a setup with fixed role names

The stack is deleted only after the bucket is off every workspace and the storage destination's delete has finished, or the Anthropic account team says to proceed. Deploying the template again later doesn't restore Anthropic's access.